The Inspector V2 Working Group of the Model Context Protocol (MCP) community delivers two things: a shared architecture called Inspector Core and a comprehensive testing apparatus. Inspector Core maximizes code reuse across the Web, command-line (CLI) and terminal UI (TUI) Inspector implementations. The group exists as a cross-maintainer collaboration because the work spans UI, protocol tooling and test infrastructure, which no single maintainer owns.